**We're moving a Messages API app to Managed Agents on the first-party Claude API. Will we lose model choices if we want to keep controlling where inference runs?**

You won't. On the Claude API, data residency (the `inference_geo` setting for where inference runs) is available for the Messages API and Claude Managed Agents on an identical list of models:

- Claude Fable 5.2, 5.1 and 5
- Claude Mythos 5.2, 5.1 and 5, plus Claude Mythos Preview
- Claude Opus 5.6, 5.5, 5, 4.8, 4.7 and 4.6
- Claude Sonnet 5.6, 5.5, 5 and 4.6
- Claude Haiku 5.5

What changes is where you set the value. The Messages API takes `inference_geo` per request or from a workspace default, while Managed Agents pins it in the agent's model configuration.